**Times line up, `state` is `in_force`, but I have `completed` stored and the endpoint says `attested_accepted_risk`. Match?**

Not a Match. In the Compliance API Security posture comparison, three conditions must hold. `attestation.attested_at` equals the `created_at` of the newest stored `attested`, `changed`, or `renewed` activity, compared as times rather than strings. `state` is `in_force`. And the response's `status` pairs with the activity's:

- `completed` pairs with `attested_completed`.
- `accepted_risk` pairs with `attested_accepted_risk` or `failed_check_accepted_risk`.
- `control_failed` pairs with nothing.

Your case meets the first two conditions and fails the third, which makes it a Look into. Hold off for now. If the next run that reads the organization shows the same mismatch, contact Anthropic support, once.